On the Messages API, a developer building with Claude takes on three responsibilities: writing the agent loop (the repeating cycle that drives an agent's work), running the tools, and running the infrastructure. In exchange, this path leaves more control with the developer than either of the other two build paths, the Claude Agent SDK and Claude Managed Agents.